**Our cluster's issuer URL starts with `https://`, so Anthropic can just look up the signing keys itself, right?**

Only if it can reach them. For a Kubernetes federation issuer in Claude API Workload Identity Federation, network reachability decides where the JWKS (the key set used to validate token signatures) comes from.

When the issuer is public, meaning its JWKS endpoint is reachable from the public internet over HTTPS on port 443, set `"jwks": {"type": "discovery"}`.

An `https://` prefix doesn't make it public. Many self-managed clusters use `https://kubernetes.default.svc.cluster.local`, which is not reachable from the public internet. For such a cluster, choose `"type": "inline"` and paste in the cluster's keys, which you fetch from inside the cluster.